**Q: How does outbound sending work in the Claude Code iMessage plugin? Worried about message text breaking the AppleScript.**

The iMessage plugin sends with `osascript`, running an AppleScript of the form `tell application "Messages" to send …`. The message text and the chat GUID, which identifies the target conversation, are passed through argv, the script's argument list. Handing them over as arguments avoids escaping problems; the plugin's README puts it as "there's no escaping footgun." Note that the first outbound reply triggers a macOS Automation permission prompt ("Terminal wants to control Messages"), and you need to click OK on it.